# How to resolve a file 404 from the Compliance API

When Anthropic's Compliance API returns a 404 `not_found_error` for a file, the ID either does not exist in any organization your key can read or points to a deleted file. The prefix of the ID you sent decides the next step.

## IDs that start with `claude_proj_file_`

The message is:

```text
No file is found with the provided id.
```

Do not assume deletion. Saving one of these files assigns it a fresh ID, and an ID recorded before the latest save usually fails this way although the file remains. List the project's attachments to get the current ID:

```http
GET /v1/compliance/apps/projects/{project_id}/attachments
```

## IDs that start with `claude_file_`

The message looks like this, on the file endpoints and the generated-file endpoints alike:

```text
File not found: 0d3b8f72-6c1e-4a59-b2de-7f4c9a1e5b60
```

The value shown is the file's underlying UUID, not the ID from your request. If the ID came from a message's `generated_files` array, begin by looking up its chat with Get chat messages. Otherwise, reconcile against the Activity Feed, which `GET /v1/compliance/activities` serves:

1. Pass `claude_file_uploaded` and `claude_file_deleted` to the `activity_types[]` filter and review the recent records.
2. Search for a `claude_chat_deleted` activity on the chat that held the file. A file removed together with its chat produces no `claude_file_deleted` record of its own.

## After confirming a deletion

The content cannot be retrieved any longer. The file's activity records are still available, since the feed holds them for the 6-year retention window.